Jonas maintains a nightly provisioning job that connects each team's Claude workspace to the company's trace collector. Afraid that a rerun would create duplicates, he keeps a text file of the workspaces already handled, and the file keeps drifting out of date.

He can drop the file. The job calls Add a Telemetry Destination Workspace, a beta endpoint of the Claude API that puts one workspace on the list of a telemetry destination, the target that receives workspaces' spans:

```
POST /v1/organizations/telemetry_destinations/{destination_id}/workspaces/{workspace_id}
```

If the workspace is on that list already, the call changes nothing and hands back the existing entry. A repeated call after a crash or a timeout therefore leaves the list as it was. His job should still expect a rejection for an archived workspace that isn't on the list yet.